# Five questions about listing callers for a Claude API tool

Programmatic tool calling lets Claude call your tools from Python code running in a code execution container. It needs code execution tool version `code_execution_20260120` or later and a supported model such as `claude-opus-5-6`. The `allowed_callers` field on a tool definition names the contexts that can call the tool.

**What happens when the field is left out?**
The tool behaves as if you had written `["direct"]`, and Claude is guided to call it in the traditional way.

**What else can the field hold?**
There are two more values. `["code_execution_20260120"]` guides Claude to use the tool only from within code execution. `["direct", "code_execution_20260120"]` leaves both routes open.

**Is listing both the safest choice?**
It is valid, but picking one caller per tool is recommended. A single value gives `claude-opus-5-6` and other supported models clearer guidance about how best to use the tool.

**My request declares `code_execution_20260521`. Must the tool definitions change?**
No. The field accepts `"code_execution_20260120"` and `"code_execution_20260521"` and treats them as interchangeable, so either tool version satisfies a tool that lists either string. Response blocks tag the caller as `code_execution_20260120` whichever version the request declared.

**Does a code-only setting guarantee that no direct call arrives?**
It does not. The field shapes how the tool is presented to Claude, and it is validated against `tool_choice`, but the API does not enforce it as a hard block on direct calls. Supported models such as `claude-opus-5-6` are strongly guided to respect it. Your client should still handle a direct `tool_use` block for every tool it defines, and the field must not serve as a security boundary.